A senior estimator expected a line to reuse an older housing's model. Before trusting the hours, she needs to know whether it actually did.

The rfq-to-quote skill in the Claude for Manufacturing plugin makes this visible. When Path B (adapting a different part's model) falls back to C2 (building from the drawing), Claude says so in one line that names both paths: *"Path B: PN-4402-A model not on file; built from the drawing as C2."* The geometry estimate is emitted as:

```
geometry_path: C2
origin: built_from_drawing
base_model_ref: null
```

The fallback and its reason become the first entry in `questions_for_estimator`. The skill gives the reason for this labelling: calling the line Path B would tell the estimator that a prior part's proven geometry was reused when it was not.